**Which revision does a mounted GitHub repository use?**

With no revision specified, a GitHub repository mounted into a Claude Managed Agents session (beta header `managed-agents-2026-04-01`) is on its default branch. Working from something else, such as one exact commit, takes one more field on the `github_repository` resource. A commit is written `{type: "commit", sha: "..."}` and a named branch is written `{type: "branch", name: "..."}`. Either object is the value of `checkout`.

```json
{
  "type": "github_repository",
  "url": "https://github.com/owner/repo",
  "authorization_token": "ghp_...",
  "checkout": { "type": "commit", "sha": "..." }
}
```